The Anthropic VC Partner Program evaluates venture capital (VC) firms on multiple factors. Anthropic names these: the fund's performance and market traction; the maturity and scope of the fund's AI investment strategy; and existing Claude adoption and integration among its portfolio companies. Anthropic introduces the list with the words "including but not limited to", so the named factors are not exhaustive.